# Design note: an internal tool for RBAC Group removals

**Goal.** Administrators want a button that takes a User out of an RBAC (role-based access control) Group when that person changes teams. The tool would call the Claude API's beta Remove RBAC Group Member endpoint, `DELETE /v1/organizations/rbac_groups/{rbac_group_id}/members/{user_id}`.

**Availability.** The design assumes a Claude Enterprise organization. No other organization has access to the RBAC Groups API, so the tool has no use elsewhere.

**Groups the tool leaves alone.** When an identity provider provisions a group, the group's source type is `"scim"` and its membership cannot be modified via the API. The tool therefore disables the removal button for those groups and shows a short message saying that the API cannot change their members.

**Failure handling.** The tool branches on `error.details.error_code` in the response body and treats the HTTP status as secondary information:

- With status 400, the endpoint can return `rbac_group_grants_owner_access` or `rbac_group_owner_access_unconfirmed`. Each gets its own branch, because the status is the same for both.
- With status 403, it can return `sandbox_egress_restricted`.
- A default branch covers the general HTTP errors that any Claude API method can return.

In every failure branch, the administrator sees the status, the exact code when one is present, and the group and User IDs that were sent.

**Success handling.** The tool updates its member list only after a 200 response whose `type` is `rbac_group_member_deleted`.